**How to scope a secret-rotation job on Claude Platform on AWS**

A scheduled job replaces credentials held in a Claude Managed Agents vault and regenerates a webhook's signing secret. Both tasks look alike, but IAM treats them differently.

**Vault credentials borrow the vault's actions.** Credential routes have no actions of their own:

```text
GET    /v1/vaults/{id}/credentials                GetVault
GET    /v1/vaults/{id}/credentials/{id}           GetVault
POST   /v1/vaults/{id}/credentials                UpdateVault
POST   /v1/vaults/{id}/credentials/{id}           UpdateVault
POST   /v1/vaults/{id}/credentials/{id}/archive   UpdateVault
DELETE /v1/vaults/{id}/credentials/{id}           UpdateVault
```

Grant `GetVault` and `UpdateVault`, remembering that they also authorize `GET /v1/vaults/{id}` and `POST /v1/vaults/{id}` on the vault itself. Add `ListVaults` if the job discovers vaults through `GET /v1/vaults`. Leave out the actions that act on whole vaults: `CreateVault` (`POST /v1/vaults`), `ArchiveVault` (`POST /v1/vaults/{id}/archive`) and `DeleteVault` (`DELETE /v1/vaults/{id}`). Archiving or deleting an old credential needs neither of the last two.

**Webhook rotation has a dedicated action.** `POST /v1/webhooks/{id}/regenerate_signing_secret` requires `RotateWebhookSecret`. `UpdateWebhook` does not cover it, because that action maps to `POST /v1/webhooks/{id}`. To look webhooks up first, add `ListWebhooks` for `GET /v1/webhooks` or `GetWebhook` for `GET /v1/webhooks/{id}`. The job has no use for `CreateWebhook` (`POST /v1/webhooks`) or `DeleteWebhook` (`DELETE /v1/webhooks/{id}`).

**Write the names with the service prefix.** In the policy, each action carries the namespace, as in `aws-external-anthropic:RotateWebhookSecret`.

**Confirm the run in CloudTrail.** Look among Management events. Every vault route, every credential route and every webhook route is logged under that type, reads included.